**The HD Video Resolution guide in the Zoom plugin**

HD Video Resolution is a use-case guide inside the partner-built Zoom plugin, which lives at `partner-built/zoom-plugin` in Anthropic's knowledge-work-plugins GitHub repository. The Zoom plugin is a Claude plugin for planning, building and debugging Zoom integrations. This guide explains how to achieve 720p and 1080p video quality in Zoom Web SDKs, including the viewport size requirements that affect resolution. It lists two skills as needed: zoom-meeting-sdk (Web) and zoom-video-sdk (Web).